There are three ways, in the Claude Cookbooks, to connect MongoDB to an agent running on Claude Managed Agents: a host-side custom tool, a self-hosted sandbox and a self-hosted MCP connection. A single consolidated notebook describes each path and where its credential is kept, so that an agent can use a real database for retrieval, graph traversal and as its system of record. That notebook is `CMA_with_mongodb_atlas.ipynb`.